A book-club app indexes the reading notes that its Claude Managed Agents keep for each club, so members can search them. After a club closes and its notes are removed, search still returns them; the cleanup code was waiting for one removal notice per note.

Those notices never come. The notes are memories in a memory store, and deleting the store cascades to its memories and their versions without per-memory events. The single webhook `memory_store.deleted` is the only signal. It fires whenever a store is deleted, including a store that had already been archived.

The app should record which store each index entry came from. When `memory_store.deleted` arrives, the handler drops every entry for that store in one step. It makes no attempt to fetch the store, because no object is left and the event is final. The same event can arrive twice, so dedupe on the top-level `id`.